**Reusing a long prompt in Claude Code**

Pasting the same lengthy instructions into Claude Code again and again is avoidable. Put the prompt text in a Markdown file with the `.md` extension and save it under `.claude/commands`. A prompt for setting up Git worktrees, for example, could be stored here:

```text
.claude/commands/create_worktree.md
```

Claude Code then offers it as a custom slash command, which in this case is run by typing `/project:create_worktree` followed by the worktree name.